The `schema` option of `callAgent` describes the structured output that the Finance Email Tracker expects. This listener is an example in the UI State and Components Specification of the email-agent demo (anthropics/claude-agent-sdk-demos), written in TypeScript. The schema defines seven properties, and its `required` list contains only `isFinancial` and `confidence`. The `type` property is restricted to three enum values.

```typescript
schema: {
  type: "object",
  properties: {
    isFinancial: { type: "boolean" },
    confidence: { type: "number" },
    amount: { type: "number" },
    category: { type: "string" },
    type: { type: "string", enum: ["expense", "income", "other"] },
    date: { type: "string" },
    description: { type: "string" }
  },
  required: ["isFinancial", "confidence"]
}
```